Code that parses Claude Enterprise per-user token usage needs to handle five top-level keys. The usage rows arrive in `data`, the export timestamp in `data_refreshed_at`, the pagination state in `has_more` and `next_page`, and the organization's ID in `organization_id`. That is the response shape of the legacy Claude API endpoint `GET /v1/organizations/analytics/user_usage_report`. On the request side, sending the `anthropic-version` header is optional, while a key carrying the `read:analytics` scope is required.